**Which site to filter on to redraw existing Claude Code content**

A mod author who wants to alter something Claude Code already shows picks the matching render site and filters a `ui.render` hook on it. For a message in the transcript, the choices are `UserMessage` and `AssistantMessage`. A tool call has three: its row is `ToolUse`, its result is `ToolResult`, and a collapsed set of calls is `ToolGroup`. What a command printed is drawn at `CommandOutput`. In the agent panel, the row for a subagent or teammate is `AgentRow`.